**Lab: predict the webhooks from a scratch memory store, environment and vault**

This lab uses a Claude Managed Agents webhook endpoint, registered in Console under Manage -> Webhooks and subscribed to the `memory_store`, `environment`, `vault`, `vault_credential` and `agent` types before any step runs. Predict each result, then compare.

| Step | Webhooks emitted |
|---|---|
| Create a memory store | `memory_store.created` |
| Add three memories | None |
| Archive the store | `memory_store.archived` |
| Archive it again | None |
| Delete the archived store | `memory_store.deleted`, with no per-memory events |
| Update an environment without changing a field | None |
| Archive the environment, then repeat the archive | One `environment.archived` |
| Delete the archived environment | `environment.deleted` |
| Delete a vault holding two credentials | `vault.deleted` and two `vault_credential.deleted` |
| Update an agent without creating a new version | None |

*Discussion.* The store steps exhaust the memory store vocabulary, which has three types. Outside the lab, `memory_store.created` can also come from an Anthropic-operated process that clones one of your stores.

The two container deletions differ. The vault announces each credential it takes along, while the memory store's single event stands for all of its memories and versions. Repeating an archive is silent, yet deleting an archived environment or memory store is reported.

None of the deletion events leaves an object to fetch, which also holds for `agent.deleted` and `deployment.deleted`. The handler treats each as final.

*Extension.* Start a deployment run manually and confirm that no `deployment_run.*` event follows, since those types describe scheduled runs only.